**Starting a Python MCP server over standard input and output**

Once its tools are defined, a Python server for the Model Context Protocol (MCP) needs an entry point that initializes it and begins exchanging messages over STDIO. The weather server ends its file with a `main()` function, called when the script is executed directly, and that function makes one call on the server object `mcp`: `run` with `transport="stdio"`. Because stdout then carries JSON-RPC messages, log through the `logging` module, which writes to stderr. This applies to Python MCP SDK 2.4.0 or higher.

```python
def main():
    mcp.run(transport="stdio")


if __name__ == "__main__":
    main()
```